**Q: No time zone available for a record. What does data-consolidate do then, and what suffers?**

The `data-consolidate` skill in the Claude for Manufacturing plugin tells Claude not to invent a time or a zone. Every row of the consolidated dataset is supposed to carry an `as_of` timestamp with a zone, taken from the ERP (NetSuite's company preference or Infor M3's server clock) or from the source-clock row in `## Plant context`. Where neither is available, Claude is to mark the row's `as_of` as date-only, flag it, and say which downstream checks that weakens. Two are named: cross-source correlation in the `root-cause-capa` skill, and cross-midnight attribution in the `daily-production-report` skill.